"We're on Foundry" is all the intake form says for a brewery's recipe-development assistant. The contractor building it needs more, because brewers iterate on a batch for weeks and the plan is to summarize old trials while recent replies retain their reasoning.

The relevant Claude feature is compaction and preserved thinking, a Messages API beta (header `compact-2026-09-04`) that keeps thinking blocks valid in turns that follow an API-written summary. On Microsoft Foundry, its model list depends on who hosts. Both options cover Claude Opus 5.5, Claude Sonnet 5.6, Claude Sonnet 5.5 and Claude Haiku 5.5. Foundry hosted on Anthropic adds five more that Foundry hosted on Azure does not list: Claude Fable 5.2, Claude Fable 5.1, Claude Mythos 5.2, Claude Mythos 5.1 and Claude Opus 5.6. The contractor should confirm the hosting option before choosing a model.